**Skeleton of a Python weather tool**

To give Claude a way to report the temperature at given coordinates from a Python Claude Agent SDK application, write an async function that takes `args`, describe its latitude and longitude arguments, and return a text block inside `content`. The `@tool` decorator supplies the name, description and schema, and `create_sdk_mcp_server` packages the result as `weather_server`. The `"..."` below stands for the text of your result, and the server still has to be passed to `query` before the tool can run.

```python
from typing import Annotated, Any
from claude_agent_sdk import tool, create_sdk_mcp_server

@tool("get_temperature", "Get the current temperature at a location",
      {"latitude": Annotated[float, "Latitude coordinate"],
       "longitude": Annotated[float, "Longitude coordinate"]})
async def get_temperature(args: dict[str, Any]) -> dict[str, Any]:
    return {"content": [{"type": "text", "text": "..."}]}

weather_server = create_sdk_mcp_server(name="weather", version="1.0.0", tools=[get_temperature])
```